`last_activity_date`, the latest UTC day with counted activity on a row of the Claude API's beta List User Activity endpoint (`GET /v1/organizations/analytics/users`), depends on the query mode. In single-day mode it equals the requested `date`. In date-range rollup mode it is the latest active day from `starting_date` (inclusive) to `ending_date` (exclusive), and it never falls before the window start. The endpoint requires a Claude Enterprise plan and a `read:analytics` key, and the field is omitted while last-activity reporting is not enabled for the organization.